**Reading the verification pipeline one stage at a time**

Workload Identity Federation lets a SPIFFE workload trade a JWT-SVID, a signed JSON Web Token that carries its SPIFFE ID, for a Claude API access token. Before any SDK code is written, this pipeline shows what SPIRE Agent actually issues:

```bash
spire-agent api fetch jwt \
  -audience https://api.anthropic.com \
  -socketPath /run/spire/sockets/agent.sock \
  -output json \
 | jq -r '.[0].svids[0].svid' \
 | jq -rR 'split(".")[1] | gsub("-";"+") | gsub("_";"/") | @base64d | fromjson'
```

*Stage one, the fetch.* With `-output json`, the agent prints a JSON array holding two elements: the SVID response first and the bundle response second. Where you run it matters. For a Kubernetes registration entry, use a pod that satisfies the entry's selectors and has the agent socket mounted, reached with `kubectl exec` for instance. On a VM or bare-metal host, be the user or process that the entry's `unix:` selectors match.

*Stage two, the extraction.* The first `jq` reaches into element zero and emits the bare token. Some SPIRE versions have no `-output` flag and print a labeled block. For those, drop the flag and replace this stage with `awk '/^[[:space:]]*eyJ/{print $1; exit}'`.

*Stage three, the decode.* The second `jq` splits on dots, keeps the payload at index 1, turns `-` into `+` and `_` into `/`, base64-decodes the result and parses it as JSON.

Three claims in the output need attention. `iss` must be the OIDC Discovery Provider URL registered with Anthropic, `sub` must be the workload's SPIFFE ID, and `aud` must contain `https://api.anthropic.com`. Once they line up, run the SDK sample. Teams on a SPIFFE implementation other than SPIRE obtain the token from that product's CLI or Workload API client and decode the payload in the same way.